Missing authorization from Anthropic is one explanation when a workspace can't call a Claude model that requires data retention. Moving the calls resolves it, either to a workspace with Enterprise Frontier Safeguards (EFS, a beta Zero Data Retention offering) or to one on Anthropic-managed storage, which means Anthropic keeps the prompts and responses in encrypted form. The workspaces subject to this rule are those on Legacy ZDR (Zero Data Retention), and the authorization must cover that model under Legacy ZDR.